**Is there an update call for a Claude message thread? I'd like to move an ongoing conversation from `claude-sonnet-5-6` to `claude-opus-5-6`.**

You make the change by starting a new thread. In the message threads beta (header `message-threads-2026-08-12`), `model` is a fixed field, so a continue request with a different value returns a 400 error with the code `thread_fingerprint_mismatch`. Send the full conversation from your own copy in a request with `"thread": {"type": "create"}`, the new `model`, and your `system` and `tools`. Continue from that response's `id`. The same route applies to any fixed field, such as `tool_choice`, and to the create-only `system` and `tools`. If you change `system` or `tools` on a model with preserved thinking, leave the old `thinking` and `redacted_thinking` blocks out.